**Ownership and permission rules for `managed-settings.json`**

`/etc/claude-desktop/managed-settings.json` is honored by Claude Desktop on third-party (3P) on Linux only when the user it configures can't edit it. Two sets of checks apply:

- The file must be a regular file and not a symlink, owned by root, readable by the users it configures, and neither group- nor world-writable.
- `/etc/claude-desktop` must be a directory and not a symlink, owned by root, and neither group- nor world-writable.